Verbose logging revealed nothing new to the builder of a food-truck locator's menu translator. Every refused Claude API login prints the same two words, whether he breaks the audience, the subject or the expiry on purpose.

That is intended. In Claude Platform's Workload Identity Federation, a workload posts its identity provider's JWT to `POST /v1/oauth/token` to receive a short-lived Anthropic token. Any denial of that JWT returns a `401` `authentication_error` whose message is always `Authentication failed`. A distinguishable error would let a caller probe how a federation rule is configured, so the message cannot be used for diagnosis.

The deny reason is recorded in the authentication history of the Claude Console, at https://platform.claude.com/keys/workload-identity?tab=history. An entry might show `match_subject_prefix`, for example, when the `sub` claim fails the rule's `subject_prefix`. A `401` with no matching entry usually means that Anthropic did not recognize the `federation_rule_id`.